A wedding-planning app offers a packing checklist for the big day. It runs on Claude Sonnet 5.6, and the rings, vows and vendor numbers all come back woven into paragraphs. The developer wants bullets. The shared system prompt, written to keep advice articles in prose, includes a line beginning "DO NOT use ordered lists (1. ...) or unordered lists (*)".

Claude Sonnet 5.6 follows formatting instructions very closely, so a rule against lists is the first place to look. Strict anti-Markdown prompts can, depending on the model, suppress structure that the content needs, and a checklist needs list structure.

The fix on Claude Sonnet 5.6 is subtraction: if you want lists, remove the rules against them. The developer takes the no-lists sentences out of the prompt used for checklists, along with any instruction to fold items into sentences instead of bullets.